An IAM administrator is tidying permissions after his team moved Claude apps gateway to per-developer role sessions. The gateway's own role still carries an Amazon Bedrock policy, and he wonders whether some background call depends on it.

The answer depends on the upstream's `assume_role` setting, available on a gateway running Claude Code v2.1.281 or later, which makes the gateway assume a second IAM role that holds the Bedrock permissions. Once it is set, every Bedrock call on that upstream is signed with the assumed role's credentials. That includes `CountTokens`, the free call the gateway makes for spend metering. The gateway's principal, the ECS task role or EKS IRSA role, therefore needs its own Bedrock policy only for an upstream that has no `assume_role`. If he has such an upstream, the policy stays. In either case, the principal keeps its `sts:AssumeRole` grant on the second role.